**Code review: a history helper that keeps only text**

The Python helper under review works on the parsed JSON of a beta Messages API (`POST /v1/messages`) response in a conversation that uses an MCP server.

```python
def remember(messages, response):
    kept = [b for b in response["content"] if b["type"] == "text"]
    messages.append({"role": "assistant", "content": kept})
```

**Comment 1: the filter drops `mcp_tool_listing`.** While producing a response, Anthropic's server can fetch the list of tools from an MCP server and return it as an `mcp_tool_listing` block (`BetaMCPToolListingBlock`). The block carries `mcp_server_name` and `tools`, an array in which each tool has a `name`, an `input_schema` and, optionally, a `description`. The assistant message should go back unchanged with this block in it, because later requests then rely on the returned listing and do not ask the MCP server again. Suggested change:

```python
def remember(messages, response):
    messages.append({"role": "assistant", "content": response["content"]})
```

**Comment 2: display code needs a case for `fallback`.** The same `content` array can hold a block of `type: "fallback"`, with the fields `from`, `to` and `trigger`. It marks the position where one model's output gives way to another model's output, so a renderer that wants to attribute text to a model needs to notice it.

**Comment 3: plan for the streaming version.** If this code moves to streaming, the `fallback` block is delivered like a server-tool content block: a `content_block_start` and a `content_block_stop`, and no deltas. A handler that registers a block only when its first delta arrives would never record it.